**Q: We have a tight launch date, but this is also meant to become a multi-year program. I figure we ship one agent first and grow from there. Sensible?**

That plan matches what Anthropic's "Building Effective AI Agents" guide recommends. Under time-to-market pressure, it says to start with single agents and plan an evolution path, because a single agent can be deployed in weeks while multi-agent systems take months to get right.

For a long-term, multi-year strategic initiative, the guide advises designing for modular evolution from the beginning. In practice, that means building the first single agent with interfaces that support adding more agents later. It also means keeping user experiences consistent while building the capability to change the backend architecture as requirements grow.